**Page size when listing federation rules**

The page size is 20 when you list your organization's federation rules on the Claude API without specifying one. You can go as low as 1 result per page or as high as 100. The setting that controls this is the `limit` query parameter, an optional number on the beta List Federation Rules endpoint (`GET /v1/organizations/federation_rules`). An organization with more than 100 matching rules therefore needs several requests to read them all.